**A size ranking that gives no schedule or budget**

No person-months, no schedule, no cost and no date: those are barred from the part of a code-modernization plugin assessment that describes how large a legacy system is. What it does give is the COCOMO index together with KSLOC, the system's thousands of source lines of code, so the system can be ranked against others, plus a plain statement that the number is neither a timeline nor a cost. In the `ASSESSMENT.md` written by the modernize-assess command, this part is titled Relative Scale.